A Python backend that needs to hand an end customer a link to Anthropic's Verification Portal, where they connect their user profile to their Anthropic organization, can get one in a single SDK call:

```python
client = anthropic.Anthropic()

action_url = client.user_profiles.action_urls.create(
    "uprof_011CZkZCu8hGbp5mYRQgUmz9",
    action={"type": "enroll_end_user"},
)

link = action_url.url
```

Replace the `uprof_` value with the ID of the customer's existing user profile, and read the enrollment link from `action_url.url`. The method doing the work is `client.user_profiles.action_urls.create()`. Claude Platform on AWS uses a different, beta method.